**Q: Non-technical founder here. I suspect that my AI-built app passing every click-through test tells me nothing about whether it's secure. Am I right to worry?**

You are. Anthropic's Founder's Playbook for AI-native startups says that agentic coding tools "generate code that works, not code that is inherently secure." Functional code is the easy part, the guide explains, because either the feature works or it doesn't. Security is different: vulnerabilities are invisible until they're exploited. That leaves no natural feedback loop to alert a first-time founder that something is wrong. The guide files this challenge under the heading "Insecure by inexperience," where founders rush applications to market without first understanding fundamental security principles.